An engineer at a logistics software company is writing a setup ticket. The company serves Claude to freight brokers through Amazon Bedrock and wants to offer them customer-controlled storage for retained prompts and responses. She needs to know what to gather first.

The program is Enterprise Frontier Safeguards (EFS), and her company would join as a platform, meaning a business that serves Claude to its own customers. Five things are required:

* An AWS account for the customers' traffic.
* An AWS role whose permissions include `sts:GetWebIdentityToken` and `sts:TagGetWebIdentityToken`.
* AWS CLI version 2.42.0 or later.
* An Anthropic organization, with the `ant` CLI signed in as an Organization Admin.
* Permission to apply as a platform, given by the company's Anthropic and AWS account teams.

A laptop with an older AWS CLI needs an upgrade, and the ticket needs contacts at both Anthropic and AWS.